**Assistant prefill on current Claude models**

Assistant prefill means ending a Claude API request with an assistant message, for instance one holding the text of an earlier reply that was cut off by the `max_tokens` output limit. Current models do not accept it. Claude Opus 5.5, Claude Sonnet 5.5, Claude Fable 5.1 and Claude Haiku 5.5 all return a 400 error for a request whose last message is an assistant message, so prefill cannot continue a truncated response on any of them. It is accepted only on the legacy Claude Haiku 4.5.